Two separate questions apply to each action Claude Code takes. The first is whether the tool call goes ahead and whether you get asked beforehand, and the permission mode answers it. The second is what the command can access after it starts, and isolation answers that one. The controls complement each other: under a mode that runs actions without a prompt, their reach is capped by the isolation boundary.